**SEP-2663's example of a failed task**

SEP-2663, the MCP Tasks Extension proposal created 2026-04-27, illustrates a task whose underlying request hit a JSON-RPC error during execution. The task is delivered inside the response's `result` object, with status `failed`, a diagnostic `statusMessage`, and the JSON-RPC error nested in `error`. The example reflects the design accepted at Final status; the current specification is authoritative.

```json
{
  "jsonrpc": "2.0",
  "id": 4,
  "result": {
    "resultType": "task",
    "taskId": "786512e2-9e0d-44bd-8f29-789f820fe840",
    "status": "failed",
    "createdAt": "2025-11-25T10:30:00Z",
    "lastUpdatedAt": "2025-11-25T10:40:00Z",
    "ttlMs": 3600000,
    "statusMessage": "Tool execution failed: API rate limit exceeded",
    "error": {
      "code": -32603,
      "message": "API rate limit exceeded"
    }
  }
}
```